**`ofString()` inside a Java tool lambda**

`BetaToolResultBlockParam.Content.ofString()` turns a string into the value that a `BetaRunnableTool` function returns in the Claude Java SDK. That function is a lambda, so it can reach objects the application already holds, such as `weatherService` below, an instance of the application's own `WeatherService` class. The tool then goes to the tool runner, a beta helper that invokes it when Claude calls it.

```java
WeatherService weatherService = new WeatherService();

BetaRunnableTool getWeather = BetaRunnableTool.of(
    GetWeather.class,
    input -> BetaToolResultBlockParam.Content.ofString(
        weatherService.currentWeather(input.location, input.unit)));
```